The use case guides and the Claude Cookbook are both learning resources for Claude Platform, yet they hold different kinds of material. Each use case guide is an in-depth production guide for building a common use case with Claude, and the overview is at https://platform.claude.com/docs/en/about-claude/use-case-guides/overview. The Cookbook, at https://platform.claude.com/cookbook, is a set of code samples and implementations that can be replicated.